**Q: I'm new to administering Claude Desktop on 3P. Is sending files to our managed MCP servers the same setting as getting files back? And what key is behind "Interactive content"?**

Uploads and downloads are separate managed-configuration keys in Claude Desktop on 3P (third-party deployments). `mcpFileUploadsEnabled` allows file uploads to managed MCP (Model Context Protocol) servers, and `mcpFileDownloadsEnabled` allows file downloads from them. A third file key, `mcpFileMentionsEnabled`, lets members add files with @. The setting that the app calls "Interactive content" is `mcpAppWidgetsEnabled`. These four keys are in the Connectors category, and each also works with the Admin Console.